**Which HTTP headers do I need when I poll an MCP task over Streamable HTTP?**

Under SEP-2663, the Model Context Protocol Tasks Extension proposal (created 2026-04-27, status Final), a client that sends `tasks/get`, `tasks/update`, or `tasks/cancel` over the Streamable HTTP transport MUST set the `Mcp-Name` header to the value of `params.taskId`. The `Mcp-Method` header carries the JSON-RPC method name. Both headers are defined by SEP-2243. A poll for one task would carry these values:

```
Mcp-Method: tasks/get
Mcp-Name: 786512e2-9e0d-44bd-8f29-789f320fe840
```

The same rule covers all three task methods, so for a cancellation `Mcp-Method` would be `tasks/cancel` and `Mcp-Name` would still hold the task ID. SEP-2663 is kept as a record of the design as accepted, and the current MCP specification is authoritative.